So that `httpx`-patching mocks see requests from `anthropic` Python SDK 1.x, pytest has to alias `httpx` to its fork `httpx2` before the mocks and test modules load. The configuration goes in `pyproject.toml` under `[tool.pytest.ini_options]`, or in the matching place in `tox.ini`, `setup.cfg` or `pytest.ini`. Options already listed in `addopts` stay, and the new flag is added beside them. That flag loads a two-statement plugin saved as `tests/_alias_httpx.py`.

```toml
[tool.pytest.ini_options]
addopts = "-p tests._alias_httpx"  # merge into any existing value
pythonpath = ["."]
```

```python
# tests/_alias_httpx.py
import httpx2

httpx2.alias_httpx()
```